**Controller and Processor in Claude for Work**

Two roles describe who does what with the data in a Claude for Work account, which is Anthropic's commercial offering on the Team and Enterprise plans. The organization that creates the account is the customer, and the people who submit data through that account are its Users. Anthropic's Commercial Terms of Service name the customer as the "Controller" of the data that those Users submit. Anthropic takes the other role and acts as a "Processor" of the same data on the customer's behalf.

The Controller is the party that makes the decisions. A Team or Enterprise customer determines who can be a member of its team, and so it determines whose submissions fall under the account. The customer also gives Anthropic instructions for how the submitted data can be used.

The Processor is the party that acts on those decisions. Two limits define Anthropic's work in this role. It processes the Users' data only as the customer has instructed, and it does so in order to provide the Claude service.

The roles fit together in a single direction: instructions travel from the customer to Anthropic, and Anthropic's processing follows them. When a company opens an Enterprise plan account and an employee types a message to Claude, the employee is a User, the company is the Controller of that message, and Anthropic is the Processor. The assignment is identical for a company on the Team plan, since both plans are Claude for Work.